The ncr-writeup skill in Anthropic's Claude for Manufacturing plugin defines what a nonconformance report may cite as a requirement: something "stated, measurable, and locatable in a document." It lists four places a requirement can come from, ordered roughly by how often each turns out to be the right one. The customer drawing comes first, followed by the internal specification, then a standard clause, and last a customer purchase-order requirement.